# True or false: GitHub access in Claude Managed Agents

Each statement concerns a session with a `github_repository` resource, which is a GitHub repository mounted into the session's container using a Personal Access Token passed as `authorization_token`.

**1. "The agent has to run `git clone` as its first step."**
False. The platform clones the repository during session initialization, ahead of the agent's execution. The agent's own git work (reading, editing, committing, pushing) goes through the `bash` tool.

**2. "A script that the agent writes could print the token from inside the container."**
False. The token never enters the container. Pulls, pushes and GitHub REST calls against the attached repository are routed to a git proxy on Anthropic's side, and the token is injected only after the request is out of the sandbox.

**3. "A fine-grained token with `Contents: Read` lets the agent push a branch."**
False. That level allows cloning only. Pushing changes and creating pull requests need `Contents: Read and write`.

**4. "With a read-and-write token, the mounted repository alone is enough to generate pull requests."**
False. The resource grants filesystem and git access only. The agent also needs access to the GitHub MCP server, whose `create_pull_request` tool opens the pull request.

**5. "The token can be changed without ending the session."**
True. The TypeScript SDK rotates it on a running session:

```ts
await client.beta.sessions.resources.update(resourceId, {
  session_id: session.id,
  authorization_token: replacementToken,
});
```

The value for `resourceId` is the resource's `id`, returned at session creation and by `resources.list()`.